To see which customers are more than 30 days late paying, a Business Pulse reader looks at a list that gives each one's name, the amount owed and the days overdue, in this shape:

```markdown
- {{customer}} — {{CCY}} {{amount}} ({{days}} days overdue)
```

Above it sit three figures: cash balance and how it moved week over week, revenue so far this month compared with last month, and total accounts receivable across open invoices. `{{CCY}}` is the business's currency code. All of this forms Cash & Finance in the output template of business-pulse, a skill in Anthropic's Small Business plugin.